**`mcp_server_url` and `secret_name`: the two vault lookup keys**

`mcp_server_url` and `secret_name` are the keys by which credentials in a Claude Managed Agents vault are found. A vault is a store whose credentials Anthropic manages on your behalf, and each key serves one category of credential:

| Key | Category | Credential types |
|---|---|---|
| `mcp_server_url` | MCP (Model Context Protocol) credentials | `mcp_oauth`, `static_bearer` |
| `secret_name` | Environment variables | `environment_variable` |

The value of `secret_name` is the name of the environment variable itself.